To decide whether a requested delivery date holds, four things are examined in sequence and the date is then tested against all of them. First comes the work the new job adds, then the load already on the same work centres from now until the requested date, then material lead time, then outside processing lead time. The fifth step asks whether the date survives all four. Anthropic's Claude for Manufacturing plugin prescribes this order in the date check of its `quote-build` skill.